**I was under the impression that Claude Managed Agents only runs on Opus and Sonnet. Could I really point an agent at Haiku?**

You can. Claude Managed Agents (beta) supports two Haiku models, `claude-haiku-5-5` and `claude-haiku-4-5-20251001`. The second ID includes its date suffix.

Support extends to two more families besides Opus, Sonnet and Haiku. The three Fable models are `claude-fable-5-2`, `claude-fable-5-1` and `claude-fable-5`. The four Mythos models are `claude-mythos-5-2`, `claude-mythos-5-1`, `claude-mythos-5` and `claude-mythos-preview`. That makes nine supported model IDs outside Opus and Sonnet, across Fable, Mythos and Haiku.